**Q: The Claude login email arrived fine, but neither the link nor the code gets me in. Should I just keep retrying?**

Start by noting the error message you see, because it decides the next step. If you are creating a Claude account or logging in for the first time and the message is about your phone number, the issue concerns phone number verification, and the Claude Help Center article "Verifying your phone number" covers it. For anything else, visit the Claude status page to check for known service disruptions or maintenance activities. When the status page shows an ongoing system-wide incident, it's best to wait until service is restored before you attempt further troubleshooting.